An IT administrator at an agricultural research institute is puzzled by a report. Since staff began doing their science work inside Claude, the numbers of active people and sessions keep climbing, yet the message total has stopped moving. He suspects broken tracking.

The pattern is expected. The standalone Claude Science desktop app has closed and Claude Science has moved into Claude. Use of the Claude Science plugin in Claude adds to three counts: active members, sessions and skills. Other counts, such as messages, cover only the standalone app. A researcher who works entirely through the plugin therefore raises the member, session and skill figures while leaving the message figure untouched. To judge current adoption in Analytics, the administrator should read active members, sessions and skills rather than messages.